A systems administrator who collects customizations installs a new glowing background, starts a new local session in the Claude Code Desktop app's Code tab by sending a message, and sees no change. He already runs another mod, a Claude Code plugin, that puts a night sky behind the chat. A session has only one theme, and a mod that calls `$.theme.set` replaces the session's backdrop whichever mod set it, so two theme-setting mods compete for the same slot. The fix is to turn off any other mod that sets a theme and start a new session. For a mod saved under `~/.claude/skills/`, turning it off means moving its folder out of that directory. The glowing background uses the `Shader` element, which runs GPU code over an `Svg` and requires Claude Code v2.1.326 or later in the Code tab.